# Decision guide: which Agent Proxy task is this?

A team that runs Claude Code self-hosted environments with the self-hosted Agent Proxy (public beta) looks after two things: the proxy, which sessions use to reach allowed hosts, and the fleet of runners pointed at it. Use the question at hand to pick the area of work.

| Your question is about | Area of work | What that area includes |
| :- | :- | :- |
| How much the proxy passes to Anthropic | Limiting what Anthropic receives | Redaction, request hooks, secret references |
| Readying the proxy for production | Agent Proxy production deployment | Runner registration, paths around the proxy, git and GitHub limits, Kubernetes |
| Readying the runners for production | Self-hosted environment production deployment | Hardening, egress and git for the runner fleet |
| Changing or fixing a proxy that is already running | Updates and troubleshooting | New versions, the key, the serving CA, rollbacks, health checks, error messages |

**Two production deployments.** The middle rows are easy to confuse because both mention git. If the concern is a git or GitHub limit of the Agent Proxy, how a runner registers, or a route that goes around the proxy, it belongs to the proxy's deployment. If the concern is hardening the runner fleet, its egress or its git setup, it belongs to deploying the self-hosted environment.

**Data controls.** The Agent Proxy does send Anthropic some data. To narrow what Anthropic gets, choose among redaction, request hooks and secret references.

**Maintenance.** Installing a new proxy version, rolling back, replacing the Agent Proxy key and dealing with the serving certificate authority (CA) are all update tasks. Health checks and error messages sit in the same area, so a failing proxy is investigated there.